**Q: Which permissions does a Claude Enterprise Admin API key need to list members versus invite or remove them?**

The HTTP method decides it. On an Enterprise Admin API key, the member and invite `GET` endpoints need the `read:members` scope. That covers listing members, reading one, and checking invites. The custom-role endpoints under `/v1/organizations/rbac_roles` accept `read:members` too, so the same key can read your custom roles.

Member and invite `POST` and `DELETE` endpoints need `write:members`. Those are the calls that send or withdraw an invite, change a role, sign a member out everywhere (beta) or remove a member. One case needs more: assigning the `managed` role, whose permissions come from custom roles attached to the member's groups, requires `write:rbac_groups` in addition to `write:members`.